Fully accurate bounding boxes are the condition for ending validation of a PDF form that has no fillable fields. A red entry rectangle or blue label rectangle that looks wrong in a validation image calls for three actions: correct the boxes in `fields.json`, produce the validation images anew, and inspect them once more. The cycle continues for as long as something is still off. Claude receives this instruction from FORMS.md in the research-agent PDF skill, part of the anthropics/claude-agent-sdk-demos repository.